During a cleanup, a developer at a language-learning startup finds an old Claude credential powering the flashcard generator. It has no person or service account linked to it, and it has kept running through several staff changes. She considers making another like it for a new pronunciation feature.

What she found is a workspace API key, a legacy type of Developer API key created in the Claude Console with **Linked account** set to **Not linked**. It acts as no one, works only in the workspace it was created in, and stops working when that workspace is archived.

For the new feature, Claude Platform recommends a personal key or a service account key. Both are tied to an identity, so they don't outlive the people or service accounts that own them. A shared backend feature calls for the service account key.